The `client.beta.memory_stores.*` methods are how Python code reaches memory stores, the Claude Managed Agents public beta feature that keeps text documents across sessions. On every one of these calls the SDK sets the `agent-memory-2026-07-22` beta header itself. If the installed SDK has no `client.beta.memory_stores`, the fix is to upgrade to the latest release. A call such as this one needs no header argument:

```python
store = client.beta.memory_stores.create(
    name="User Preferences",
    description="Per-user preferences and project context.",
)
```